The example Kubernetes Operations skill, part of the enterprise-devops sample plugin in plugin-dev (anthropics/claude-plugins-official), assigns a role to each of three Service types. ClusterIP is for internal communication. NodePort gives external access in non-production settings, while LoadBalancer gives external access in production. The skill treats Ingress separately as the layer for HTTP/HTTPS routing, covering path-based routing, host-based routing, TLS termination and load balancing.